After a demo with a hospital supply buyer, Priya has four chores left: change the deal record, email the buyer, tell her team how it went, and put the next meeting on the calendar. She would like to know whether Claude can carry these out or only give advice about them.

Claude's Sales plugin, listed in the Claude marketplace, takes these actions. Its listing says that it updates records, drafts or sends email, posts to chat and books meetings "when you ask." That condition matters: the actions follow a request from the user. Priya can ask for the record update, ask for the email either as a draft or to be sent, ask for the chat post, and ask for the meeting to be booked. The plugin uses the CRM, email, calendar and chat tools that her team already has.